The `model` field of the beta advisor tool lives inside `tools`, so changing it counts as an edit to `tools`. On Claude Fable 5.2 and Claude Mythos 5.2, the prefix check tests whether anything before a thinking block has changed since the model produced it. A request that returns earlier thinking blocks after the advisor change fails this check with a 400 error, so make the change in new conversations. The exception is a request with the `thinking-binding-controls-2026-08-01` beta header and this setting:

```json
{"thinking": {"type": "adaptive", "block_binding": {"prefix_mismatch_behavior": "drop_block"}}}
```